**I figured I should always fill in `resource` with our gateway URL so the token audience is right. True?**

Only in some setups. In the `inferenceGatewayOidc` object of Claude Desktop on 3P (third-party deployments), `resource` is the access-token audience of the gateway or proxy, given as an https URL or an AD FS (Active Directory Federation Services) relying-party identifier. Use it only when two conditions hold: `bearerTokenType` is `access_token`, and your identity provider supports RFC 8707.

For Microsoft Entra ID, leave it unset, because there the scopes decide the audience. Plan any edit with care, since users must sign in again after `resource` changes. The parent key is deprecated in favor of `inferenceIdpOidc`, though it keeps working and has no end date.